**Q: We call Claude through cloud providers as well as directly. Where does client-side refusal fallback work, and for which models?**

Client-side refusal fallback, the SDK middleware that retries a refused request on entries from your fallback list, is in beta on all of these platforms: the Claude API, Amazon Bedrock (bedrock-runtime included), Claude Platform on AWS, Claude Models on Google Cloud (both Anthropic managed and Google managed), and Microsoft Foundry.

Twelve models are supported:

- Fable: `claude-fable-5-2`, `claude-fable-5-1`, `claude-fable-5`
- Mythos: `claude-mythos-5-2`, `claude-mythos-5-1`, `claude-mythos-5`
- Opus: `claude-opus-5-6`, `claude-opus-5-5`, `claude-opus-5`
- Sonnet: `claude-sonnet-5-6`, `claude-sonnet-5-5`
- Haiku: `claude-haiku-5-5`

One gap applies to PHP: its clients for Amazon Bedrock (`bedrock-mantle`) and Microsoft Foundry lack the beta namespace that the middleware needs.